**Dialogue: where did the file go?**

*Priya:* Requests that reference our price list in the Claude Files API stopped working this morning. Do files vanish on their own?

*Tomás:* Only if an expiration was set. A file stays until someone calls `DELETE /v1/files/{file_id}` or its `expires_at` time arrives. Past that time, a Messages request that references it fails before inference, and fetching its content from `GET /v1/files/{file_id}/content` gives a 404 error.

*Priya:* My upload record shows `expires_at` as `null`, so someone deleted it. One long request still finished with it, though.

*Tomás:* That fits. A deleted file turns inaccessible through the API shortly after deletion, but it may persist in active Messages API calls and their tool uses. It can't be recovered, and it gets removed under Anthropic's data retention policy. You'll have to upload it again.

*Priya:* Can I find the deletion in a log?

*Tomás:* If our Compliance API was on at the time, its Activity Feed has a `platform_file_deleted` entry, provided the delete came from the Claude Console, a CLI sign-in or a Developer API key. The feed also logs `platform_file_uploaded` and `platform_file_content_downloaded`, but not listing or metadata reads. If it was off, that record doesn't exist and can't be rebuilt.

*Priya:* Our other teams run on cloud platforms.

*Tomás:* They turn on the provider's logs. On Claude Platform on AWS, that means AWS CloudTrail data events. On Claude Models on Google Cloud (Anthropic managed), it means Data Access logs in Cloud Audit Logs. The Google Cloud logs can miss Claude Console actions, so for those the team turns on the Compliance API and reads its Activity Feed.